**Seeing the damage once errors have gone quiet**

With `"drop_block"` chosen as the `prefix_mismatch_behavior` (a Claude API beta setting), a history edit no longer produces a failed request, so a different signal has to reveal how often preserved `thinking` blocks are lost. The recommended tally is kept per session, and its unit is the response. Its purpose is to lead to a repair of the edit. A response is added to the tally when its `input_transformations` field has a `prefix_binding_mismatch` entry.